Switching a session from `claude-sonnet-5-6` to `claude-fable-5-2`, or to any other supported model, leaves one thing unchanged: rubric-graded iteration is still a beta capability. No model offers it with a different status. The capability in question, where a grader in a separate context window scores the agent's artifact and returns feedback for another round, is the outcomes feature of Claude Managed Agents, and it is in beta on every model.